`tres-tx-story`, a skill in the TRES Finance plugin for Claude Code, spaces the arrows in its diagram evenly, 34px apart, centred on `node_centre_y`, the vertical centre of the nodes. With N non-gas arrows:

```
First arrow y = node_centre_y - ((N-1) × 34) / 2
Each subsequent arrow y += 34
```

Outflow arrows (wallet to contract) occupy the left half and inflow arrows (contract to wallet) the right half. With exactly one inflow and multiple outflows, the inflow arrow is centred at `node_centre_y`.